**An adapter layer for Zoom Probe SDK diagnostic reports**

An app that reads diagnostic report fields from the Zoom Probe SDK should put an adapter layer over them, according to the Zoom plugin for Claude, a partner-built plugin hosted in anthropics/knowledge-work-plugins. The plugin's validation notes found that field names differ by where a developer looks, a mismatch they term report shape drift. Besides the documented pair `basicInfo`/`supportedFeatures`, the `zoom/probesdk-web` sample README mentions a second pair, `basicInfoEntries`/`featureEntries`.